Classifier refusals, which set `stop_reason` to `refusal` when a safety classifier declines a request, are available in the Messages API on the Claude API for these models:

- Claude Fable 5.2, Claude Fable 5.1, Claude Fable 5
- Claude Mythos 5.2, Claude Mythos 5.1, Claude Mythos 5
- Claude Opus 5.6, Claude Opus 5.5, Claude Opus 5
- Claude Sonnet 5.6, Claude Sonnet 5.5
- Claude Haiku 5.5